The printed CA fingerprint of an install can mislead in two ways during a Claude Enterprise MCP tunnel check: the command prints nothing, or it prints a value that an Owner doesn't find under **Certificates**. For an install that has ever connected to this tunnel, either result means its proxy can be using an old certificate authority (CA) that the command doesn't show. Add the old fingerprint from your records to the list of expected CAs.